A prompt cache stays useful to a Claude API conversation only while the model stays the same; change the model between turns and the cache starts over. That behavior sets where a router should make its decision. It picks a model when a conversation begins, based on the kind of traffic, and leaves that choice alone until the conversation ends. Different kinds of traffic can still run different Claude models. The pattern is routing per conversation rather than within it.